**Q: I take it a RED NDA from the commercial-legal plugin goes to our general counsel and stays out of the approvals workflow?**

Yes. In the nda-review skill of Anthropic's commercial-legal plugin (claude-for-legal repository), RED means stop and talk to legal first. The next step is to send the triage to the GC or the escalation person named in the plugin's CLAUDE.md config. The output says not to send it to the CLM (the team's contract management system) or approvals workflow, and adds: "Do not tell the counterparty we'll sign."

For each critical issue, the RED output gives an exact quote from the NDA, the specific risk and the playbook position it violates, legal risk and business friction ratings, and a recommended response: use our paper instead, push back with specific language, or walk.